**Q: I'm exposing a log file as an MCP resource. I believe the server can tell the client when it changes, so the host picks up new lines. Is that right?**

Yes. Model Context Protocol (MCP) resources, which are URI-identified data that the host reads, can notify the client when they change. This is called a subscription, and it works in three steps:

1. The server declares `subscribe: true` in its capabilities.
2. The server emits `notifications/resources/updated`.
3. The host re-reads the resource.

The reference on resources and prompts in the `build-mcp-server` skill (`mcp-server-dev` plugin, anthropics/claude-plugins-official) calls subscriptions useful for log tails, live dashboards and watched files, so your case is one that it names.